# How to Get a Zoom Contact Center Channel UI to Open on iOS

These steps follow the Contact Center iOS preflight runbook in the partner-built Zoom plugin for Claude, kept in Anthropic's anthropics/knowledge-work-plugins repository.

**Step 1: Settle what you are integrating.** Confirm your channel target and your integration mode for iOS. The runbook points out that lifecycle rules differ between the Contact Center app path and the web embed path, so you need to know which one you are on. If you use a mobile SDK, also verify the native service lifecycle and the listener registration order.

**Step 2: Match the credential to the use case.** Chat, video and ZVA entry points need an `entryId`. Scheduled callback and campaign/tag use cases need an `apiKey`. When in-client app behavior is needed, check the Zoom App credentials and the required scopes as well.

**Step 3: Start up in the order the runbook gives.**

1. Initialize the SDK context early.
2. Get the channel service, and register listeners or delegates before taking any actions.
3. Authenticate or log in where that is required.
4. Start or fetch the channel UI, and handle engagement status transitions.

**Step 4: If the UI does not open, go back to steps 2 and 3.** The runbook's decision tree gives two explanations for this symptom. One is an invalid `entryId` or `apiKey`. The other is a missing init/listener sequence. For a chat entry point, that means confirming the `entryId` is valid, and confirming that the SDK context was initialized and the listeners were registered before the code tried to start the channel UI.